To see vendor and translator assignments, read a word count report or examine workflow details, a Smartling user can ask an AI assistant. The same route produces lists of projects, users and accounts across the whole Smartling organization. These review and listing functions come from the Smartling MCP server, as set out in its Claude plugin marketplace listing.